**Q: Can I forward the privilege-log-review output around to people outside the case? It's only analysis, not the documents.**

The skill warns against that. The privilege-log-review skill in Anthropic's claude-for-legal litigation-legal plugin reads log entries and underlying documents that are, by definition, privilege-candidate material, and its review output inherits that status. The note at the end of its output template says to keep the review with privileged materials, mark it appropriately, and not circulate it outside the privilege circle, meaning the people covered by the privilege. The warning states the consequence directly: "Distributing it can itself waive protection."